SEP-985, the Model Context Protocol (MCP) proposal of 2025-07-16, ended its diagrammed flow with token acquisition and use. Once the client has fetched the authorization server metadata, the OAuth 2.1 authorization flow takes place. The client then sends a token request to the authorization server, receives an access token, and makes its MCP request to the MCP server with that token. Communication continues with the valid token. SEP-985 is a Final record of the accepted design, while the current MCP specification sets the requirements.